Which project skills does Claude Code load when the session runs in a linked checkout rather than the main one? It climbs parent directories no higher than the root of that checkout. If the root lacks a `.claude/skills` directory and you run v2.1.277 or later, Claude Code uses the project skills from the main checkout. These rules govern linked git worktrees made with `git worktree add` or the `--worktree` option.